Code that expects reasoning ahead of every tool call will find none when the call was forced. On the Claude API, a request may require a tool call while the thinking type is `adaptive`, the mode where Claude determines when and how much to think. The response then opens directly with the tool call, with the `thinking` block absent. Not every model allows this; check the exceptions that Anthropic names under "Forcing tool use" before relying on it. The behavior belongs to forced tool use under adaptive thinking, `thinking: {"type": "adaptive"}`.